To remove all metadata from a Claude Managed Agents agent on Amazon Bedrock, list every stored key in the update and give each one the value null. Nulling the entire field looks like a shortcut but leaves the metadata in place. One of two things happens: the null is ignored, or the request is rejected with a 400 error and none of its changes are saved. The field concerned is `metadata` in the body of the beta Update Agent endpoint, `POST /anthropic/v1/agents/{agent_id}`.